Knowing which files are about to disappear is the point of previewing a delete. The untracked paths that `git clean` would remove can be found with `git clean -n` and the same flags as the held command. For `rm -r`, `rm -f` and `rm -rf`, the preview is a list of the files to be deleted, with globs and `~` expanded, plus how many there are and their total size. In Claude Code, both reports come from the Blast Radius mod, which shows them before the command runs.